**Decision guide: casework in the legal-clinic plugin**

This guide matches common situations in a law school clinic to the commands and settings of the legal-clinic plugin in Anthropic's claude-for-legal repository.

**A student is opening a new case.** Use `/legal-clinic:client-intake`. It takes the student through an intake specific to the practice area, and includes red-flag spotting and conflict checks.

**A client needs an appointment confirmation or a status update.** Use `/legal-clinic:client-letter`, which drafts in plain language at a 6th-grade reading level. The draft goes to the student for editing and then to the supervisor for approval.

**A student has a case memo to write.** Use `/legal-clinic:memo`. It produces an IRAC memo scaffold, meaning the structure of the memo and a list of research gaps, and its pedagogy default is "guide." Connect a research tool first: the plugin's setup skill, cold-start-interview, advises doing so before the first case review or memo. With no tool connected, every citation is flagged as unverified, while a connected tool lets citations be verified against a current database. Cowork users connect it under Settings → Connectors, and Claude Code users authorize it when a skill prompts them.

**Someone needs to know what is due.** Use `/legal-clinic:deadlines` to view the active docket, for instance items due within 14, 7, 3 or 1 days, with warnings that follow the clinic's cadence.

**`/draft` uses the wrong caption format, or the onboarding skill `/ramp` misses something.** Look at the clinic's configuration file, `CLAUDE.md`, where the setup skill says the fix usually lies.

**The clinic's circumstances have changed.** Update the configuration. The setup skill names the usual cases: a newly added practice area, a matter in an unusual court that affects jurisdiction or local rules, and a different supervision style (formal review queue, configurable flags or lighter-touch), which many clinics change after the first semester.